**Working with clinical trial data in Claude**

Searching registered trials, analyzing their endpoints and supporting research operations all call for the NIH/NLM registry, which holds more than 500,000 clinical studies. Claude reaches it through the ClinicalTrials.gov connector. An organization that wants Claude to work with the data in its own Medidata clinical trial platform uses the Medidata connector instead. Claude for Life Sciences offers both for clinical operations and regulatory work.